On a Linux machine that has neither GNOME Keyring nor KWallet, Claude Desktop on third-party (3P) has no operating-system secure storage to encrypt with, and an API key saved in the in-app configuration window remains unencrypted. The same holds for any other device without secure storage that the app can use. The configuration window tells the user by displaying **This key is saved unencrypted on this computer.** beneath the key.